Not everything in a platform's Enterprise Frontier Safeguards (EFS) bucket is an encrypted record of prompts and responses. Safety Cases and readable text copies of flagged prompts and responses are stored there too, because of the `contents` line, which stays in place for reviewing possible misuse. In this beta on Claude models on Google Cloud (Google managed), the line belongs to the following Terraform configuration, where `project_id` is the bucket project and `anthropic_org_id` comes from platform.claude.com/settings/organization:

```hcl
module "anthropic_cms" {
  source           = "./module/cms-setup"
  project_id       = "BUCKET_PROJECT_ID"
  anthropic_org_id = "YOUR_ANTHROPIC_ORGANIZATION_ID"
  contents         = "records_transcripts_cases"

  buckets = {
    us = {
      name           = "YOUR_BUCKET_US"
      location       = "us-west3"
      endpoint_group = "us"
    }
  }
}

output "anthropic_enrollment" { value = module.anthropic_cms.enrollment }
```

The file is `main.tf`, placed next to the `module` folder.